The earnings-analysis skill in Anthropic's anthropics/financial-services repository fixes the size and look of the earnings update reports it produces. A report runs 8-12 pages and 3,000-5,000 words. It carries 1-3 summary tables and 8-12 charts. The font is Times New Roman throughout, unless the user specifies a different one.